**Sending Claude Code's PR links to an internal review tool**

*Our team reviews code in an in-house tool. The PR badge at the bottom of Claude Code opens github.com, which nobody here uses for review. Can I redirect it?*

Set `prUrlTemplate`. It is a string setting, unset by default, that can go in any Claude Code settings file (user, project, local or managed):

```json
{
  "prUrlTemplate": "https://reviews.example.com/{owner}/{repo}/pull/{number}"
}
```

Claude Code fills in placeholders from the PR URL, and you may use any of five: `{host}`, `{owner}`, `{repo}`, `{number}`, and `{url}`. The template changes the PR links Claude Code renders in the footer badge and in tool-result summaries. GitLab merge request links keep their GitLab URL, and a PR number Claude writes in a message stays as written.